`completions` is an optional field of `ServerCapabilities`, the interface in the Model Context Protocol (MCP) 2026-07-28 schema that describes the capabilities a server may support. When the field is present, the server supports argument autocompletion suggestions. Its type is a JSON object (`JSONObject`), and an empty object is enough to declare minimum baseline support:

```json
{ "completions": {} }
```